**Q: How do I get Anthropic's `ant` CLI onto a WSL machine where I have no root access? Also, can I lock it to one version?**

The install script for `ant`, the Claude API's command-line client, needs no sudo and works on Linux, WSL and macOS. This command installs the latest release:

```sh
curl -fsSL https://platform.claude.com/install/ant.sh | sh
```

Upgrading later takes the same command, run again. To pin a version, end the command with `sh -s X.Y.Z`, replacing `X.Y.Z` with the version number you want:

```sh
curl -fsSL https://platform.claude.com/install/ant.sh | sh -s X.Y.Z
```

The pinned form is useful when several machines should all run the same `ant` release.